An engineer at a recipe app is writing type definitions for the output of a bulk Claude job. She modelled the entire HTTP response as one object with an ID and a result, and now wonders where the outcomes of the other 500 requests are supposed to go.

Her type describes one line, not the whole response. The Claude API's Message Batch results endpoint returns a `.jsonl` file, and each line in it is a `MessageBatchIndividualResponse` object. That object has two fields: `custom_id`, a string identifying the request, and `result`, a `MessageBatchResult` with that request's processing outcome. A single line can look like this:

```json
{"custom_id": "recipe-0042", "result": {"type": "expired"}}
```

She should apply her two-field type to every line separately and collect the parsed objects into a list or map.